`PairedDelta.n` counts the cases present in both the variant and the reference, and those cases are the only ones that enter the comparison. In hillclimb state schema v2 (claude-api skill eval reports), each such case yields one difference: the mean across the variant's repetitions minus the mean across the reference's repetitions. `mean` and the interval `ci_lo` to `ci_hi` are then computed across these per-case differences.

```ts
mean: number,   // mean of per-case (variant_mean - ref_mean)
n:    number,   // cases present in BOTH variants
```